A climbing gym chain's developer holds a mixed bag of IDs from claude.ai: route photos from chats, schedules that Claude generated, and material from a staff training project. A single download call doesn't cover them all.

In the Compliance API for Claude Enterprise, the place where an ID appeared picks the endpoint pair:

| ID origin | Content | Metadata only |
| --- | --- | --- |
| A message's `files` array, or a `project_file` attachment | Download file content | Get file metadata |
| A message's `generated_files` array | Download a Claude-generated file | Get generated-file metadata |
| A `project_doc` attachment | Get project document content | Get project document metadata |

Get project document content returns the document's plain-text content. The two generated-file endpoints accept every ID in `generated_files`, including one that starts with `claude_file_`. For content and metadata calls, IDs are opaque strings, so routing on a prefix is the wrong approach.